**Is January 1, 2026 a permanent starting line? I was going to hard-code it as the first day of our "all time" Claude chart.**

It won't stay reachable. The Usage and Cost Analytics API (beta) puts two conditions on `starting_at`, and both must hold: it is on or after January 1, 2026, and it falls within the last 456 days. Once January 1, 2026 is more than 456 days old, a hard-coded start there breaks the second rule, so compute the later of the two limits at run time.

Send the value as an RFC 3339 timestamp with a UTC offset, such as `2026-09-01T00:00:00Z`. The range includes `starting_at` and excludes `ending_at`, and one request spans at most 31 days.